Responsibility for meeting an organization's security requirements rests with the team that deploys an MCP tunnel for Claude Enterprise. Rendering the Helm chart, reviewing its manifests and installing it on Kubernetes get the tunnel stack running, and you adapt the result to what your organization requires. What Anthropic's chart steps give you is a reference deployment.